Before talking with a client about a move to a new investment strategy, an advisor may want something that illustrates the possible transition scenarios. A personalized Tax Transition Proposal serves that purpose, and its results can be turned into a PDF through the existing workflow. Advisors who are already 55ip clients can generate such a proposal with the Claude marketplace connector called J.P. Morgan Asset Management (55ip).